A theatre company's stage manager tries to add a cue-sheet plugin and is told the name is taken, though nobody recalls publishing it. Later an upload comes back "not found". Did either attempt leave something behind?

Almost never, in both cases: a `409` or `404` response to an upload through Claude Platform's Plugins API rarely means the files were stored. Each still needs a check.

For `409 plugin_name_taken`, first see whether your own earlier attempt made the plugin. If the response has `details.plugin_id`, get that plugin and look at its `created_by` and `created_at`. Other `409` responses follow the failure table of Create a plugin or Create a version.

For `404`, check the IDs that you sent and the other causes of a `404`. If none fits, treat the response as a `5xx`, which means finding out whether the upload was stored before resending.